**Porting from the legacy Usage and Cost API: where did `account_ids[]`, `context_window[]`, and the cost `description` go?**

They were renamed or replaced in the beta Usage and Cost Analytics API:

| Legacy | Analytics |
| --- | --- |
| `account_ids[]`, `service_account_ids[]` | `actor_ids[]`, taking the same tagged IDs |
| `group_by[]=account_id`, `group_by[]=service_account_id` | `group_by[]=actor` or `actor_type` |
| `context_window[]` | `context_windows[]` |

An actor is the identity behind a request. Read `actor.user_id` or `actor.service_account_id` to get its ID.

The cost report's `group_by[]=description` and its `description` string have no counterpart. Structured dimensions do that job now: group by any of `model`, `cost_type`, `token_type`, `context_window`, `service_tier`, `inference_geo`, and `speed`. All seven fit together in a single request.